Models Overview is the Claude Platform docs page that holds the basic reference data for the whole Claude lineup. For all Claude models it provides four kinds of information: the current model IDs, the context windows, the pricing and the comparative latency. Its address is `https://platform.claude.com/docs/en/about-claude/models/overview.md`, and because that URL ends in `.md`, fetching it returns Markdown.